**Generic middleware that rewrites any message: what does TypeScript SDK v1 require?**

Experienced user here. I have a function that takes whatever message arrives and swaps in new content blocks. Anything to adjust before upgrading the Anthropic TypeScript SDK to v1?

**Answer:** Add a `role` check. `MessageParam` is now a union of user, assistant, and system types, and the system type accepts narrower content than the other two. Code that handles a message of any role has to check `role` before it replaces or adds content blocks:

```typescript
const copy: Anthropic.MessageParam =
  message.role === "system" ? message : { ...message, content: blocks };
```

The same check is needed before reading `clear_at` or `output_config`, which in `beta` exist only on the system message type.